The Chatbase connector for Claude is a remote MCP (Model Context Protocol) server, so there is nothing to install. Users sign in with Chatbase over OAuth 2.1, an authorization standard, and no API key is involved. A Chatbase account is required. According to its Claude marketplace listing, the connector works in Claude, in Claude Code and in any MCP client.